Missing the response deadline in Enterprise Frontier Safeguards (beta) leaves a mark in the closed Safety Case file. The deadline for answering this investigation request falls 7 calendar days after Anthropic sent it, a UTC time stored in `created_at`. A case with `created_at` of `2026-11-23T18:42:07Z` therefore has until the same time on November 30, 2026. Only a valid response counts, and without one the value of `status.reason.type` is `window_ended`.